**One model list shared by two platforms**

Seventeen models can be used for summarizing earlier messages without pausing a conversation on both Microsoft Foundry (hosted on Anthropic) and Claude Models on Google Cloud (Google managed). The shared list is Claude Fable 5.2, Mythos 5.2, Fable 5.1, Mythos 5.1, Fable 5, Mythos 5, Opus 5.6, Opus 5.5, Opus 5, Opus 4.8, Opus 4.7, Opus 4.6, Sonnet 5.6, Sonnet 5.5, Sonnet 5, Sonnet 4.6, and Haiku 5.5. Both platforms provide this through the Messages API as background compaction, in beta with `compact-2026-09-04`.